Everyday sales work in a Supersei workspace maps onto named tools that Claude can use. Closing out or dropping a task has `complete_task` and `cancel_task`; meetings and campaigns have `cancel_meeting`, `create_email_campaign` and `cancel_campaign`; new fields and companies have `create_custom_field` and `create_company`. The bulk tools include `bulk_delete_leads` and `bulk_enroll_in_sequence`, while `create_lead`, `assign_lead`, `change_lead_stage`, `add_lead_flags` and `add_note` cover leads and notes. All of these appear in the tool list of the Supersei CRM connector.